**Encouraged uses of Claude in the example nonprofit AI policy**

The encouraged list in Claude Academy's example AI use policy for nonprofits on Claude Team or Enterprise includes these kinds of work:

- Drafting and editing: grant proposals and reports, donor appeals and acknowledgements, newsletters, board memos, job postings
- Summarizing and analyzing: meeting notes, survey results, research and policy scans

Both are done in the organization's Claude account. A person must review anything before it leaves the organization, and names and identifiers are dropped when the task doesn't call for them.